**The `limit` query parameter of the RBAC Group list**

`limit` is an optional number on `GET /v1/organizations/claude_code/managed_settings/rbac_groups` that sets how many items each page returns. Its default is `20`, its minimum is `1`, and its maximum is `100`. The endpoint is part of the beta Claude Code Managed Settings API for Claude Enterprise organizations.

```bash
curl "https://api.anthropic.com/v1/organizations/claude_code/managed_settings/rbac_groups?limit=50" \
    -H 'anthropic-version: 2026-10-21' \
    -H 'anthropic-beta: ce-claude-code-managed-settings-2026-10-06' \
    -H "Authorization: Bearer $ANTHROPIC_API_KEY"
```